How far back can a beekeeping app let users scroll through earlier drafts of their hive agent's notes? The developer needs wording for a help tooltip. Some notes, such as the hive layout, change once a year, while the inspection log changes every week.

The notes sit in a Claude Managed Agents memory store (beta), where each mutation creates an immutable snapshot called a memory version. Every version is kept for 30 days after it's written. There is one exception: the recent versions of a live memory, meaning one that hasn't been deleted, are always kept, whatever their age.

So the rarely edited layout note might show history from well beyond 30 days ago, while older versions of the weekly log might be gone. A safe tooltip promises 30 days. Offering a longer guaranteed history means exporting versions through the API.